Every night a Java job summarizes sensor reports for a chain of greenhouses, over a connection that drops often. Nobody is waiting on the result, so the developer would like each call to Claude to try harder before giving up. The Anthropic Java SDK's default of two retries is sometimes used up during an outage.

The retry count is a client setting. Calling `maxRetries` on the builder changes it:

```java
import com.anthropic.client.AnthropicClient;
import com.anthropic.client.okhttp.AnthropicOkHttpClient;

AnthropicClient client = AnthropicOkHttpClient.builder()
    .fromEnv()
    .maxRetries(4)
    .build();
```

With this client, a retryable failure is repeated up to four times instead of two. The number counts retries, so the original attempt comes in addition. The errors that qualify stay the same: connection errors and timeouts, 408, 409, 429 and 5xx server errors.